**A warning before choosing an @-mention fallback**

Slack @-mentions do not get through Do-Not-Disturb, according to Anthropic's oncall-kit, so relying on one gives only business-hours-grade coverage, and the team is told this before deciding. The decision concerns what happens when a page-severity finding cannot be paged: `STACK.md` has no `pager` binding, or the call fails. Teams can mention the escalation group, use an always-watched channel, or wait for the morning log if they have no off-hours expectations. Their answer goes into the policy file `ONCALL.md` in advance, not improvised during an incident. The `oncall-setup` skill calls this fallback alerting.